Marta maintains an internal dashboard for a logistics firm. A conversation finished overnight, and she wants to pull up the record of what happened in one branch of it so that a colleague can read through it in the morning. She needs a list she can fetch, not a live feed.

The Claude API's beta reference for Amazon Bedrock has an endpoint for this, named List Session Thread Events. It lists the events of one thread within a session. Marta sends a GET request with two values filled into the path, the session's ID and the thread's ID:

```
GET /anthropic/v1/sessions/{session_id}/threads/{thread_id}/events
```

The path ends in `/events`. When she displays the list, her code should handle both `user.tool_result` and `agent.tool_result` events, because the result of a built-in tool call can be either one.